Designing the database for a language school's class platform, Rafael has to decide what to keep after a teacher connects Zoom and the token exchange succeeds.

The example `handleOAuthCallback` function in the Authorization Patterns reference of the Zoom plugin for Claude reads four fields from the exchange response and saves four values through `saveTokenToDatabase`, the example's storage call:

```javascript
const { access_token, refresh_token, scope, expires_in } = response.data;

await saveTokenToDatabase({
  accessToken: access_token,
  refreshToken: refresh_token,
  scope: scope,
  expiresAt: Date.now() + (expires_in * 1000)
});
```

The access token and refresh token are stored as received. The `scope` string, which lists the token's permissions, is stored for later permission checks, because User OAuth scopes are returned during the exchange and not from API calls. The expiry is computed as `Date.now() + (expires_in * 1000)`. Rafael plans one column for each of the four values.